`sierra-research/tau2-bench` is the maintained GitHub repository for τ-bench, Sierra's open-source benchmark for agentic tool use. Sierra has marked the original `tau-bench` repository as outdated. A clone of `tau2-bench` contains the current τ³ task set, with fixed airline and retail domains, while the command-line tool is still named `tau2`.

```bash
git clone https://github.com/sierra-research/tau2-bench
```